`/cim` is a command in the Investment Banking plugin, which lives in Anthropic's GitHub repository anthropics/financial-services. It drafts a Confidential Information Memorandum, abbreviated CIM, one of the deal materials the plugin covers alongside teasers, process letters and buyer lists. The command takes a single argument, a company name, and its definition file declares both its purpose and that argument in the frontmatter:

```
---
description: Draft a Confidential Information Memorandum
argument-hint: "[company name]"
---
```

An invocation therefore follows the pattern `/cim [company name]`.